**Decision guide: omit, clear or replace a field in a Managed Agents session override**

In Claude Managed Agents (beta), an `agent_with_overrides` object adjusts an agent for one new session. Decide first whether you need it at all.

- To run the newest configuration unchanged, pass the agent ID as a string.
- To run a known version unchanged, pass an object with `type: "agent"`.
- To try another model or add a tool for just this session, with no new agent version, use `type: "agent_with_overrides"`.

With the overrides form, give the agent's `id`, add `version` only when you want something other than the latest, and then make one choice for each of `model`, `system`, `tools`, `mcp_servers` and `skills`. Ruby developers write `system_` for the system prompt.

| Goal | What to send |
| --- | --- |
| Keep the agent version's value | Leave the field out |
| Run without it | `null`, or an empty array for a list field |
| Use something different | The complete new value |

Before choosing to clear, check the field against its limits:

| Field | Can it be cleared? |
| --- | --- |
| `system` | Always |
| `skills` | Always |
| `model` | Never; `null` gives 400 `agent_model_required` |
| `tools` | Only when the session's resulting `skills` is empty; otherwise 400, as skills need the `read` tool |
| `mcp_servers` | Only when no `mcp_toolset` in the resulting `tools` refers to one of the agent's servers; otherwise 400 |

For the last row, send a `tools` override without those `mcp_toolset` entries in the same create request, and the servers can then be cleared.